Redacta is a Claude marketplace plugin that replaces patient identifiers and personal data in text with labelled tokens. Among the features in its listing is a HIPAA Safe Harbor mode. The listing names this mode together with the plugin's reversibility, stating that Redacta "includes a HIPAA Safe Harbor mode and is fully reversible via a token map."